A consultant named Ingrid is setting up a Claude Managed Agents agent for an events agency. The agency has 24 existing specialist agents and asks whether the plan of a workflow run can draw on all of them.

The place to list them is `multiagent.multiagent_20261001.workflows.enabled.predefined_agents` in the `anthropic_beta_agent` resource of the Anthropic Terraform provider. It holds the predefined agents that a run's plan can use, and it allows at most 20 entries. All 24 will not fit, so Ingrid has to choose among them.

```terraform
multiagent = {
  multiagent_20261001 = {
    workflows = {
      enabled = {
        predefined_agents = [{ agent = { id = anthropic_beta_agent.venues.id } }]
      }
    }
  }
}
```

The attribute defaults to null. Null and an empty list, `[]`, both mean that there are no predefined agents.